# Worked example: planning a Q1 launch with the Claude apps

This example follows a hypothetical product manager preparing a launch. It uses four capabilities of the Claude apps as Anthropic described them on November 20, 2025.

**Step 1: State the project and the preferences.** She tells Claude that she is planning a Q1 launch and that she prefers prose over bullet points. These are Anthropic's own two examples of what Claude will remember. Claude's memory feature tracks preferences, projects and working style, and that context carries forward across conversations, so she does not begin from scratch in the next one.

**Step 2: Speak instead of typing.** At her desk, she would rather talk than type, so she uses dictation. The feature is available on desktop, and she could also use it later on mobile.

**Step 3: Bring in context from other tools.** Her team's material lives in other software. Claude connects to tools such as Notion, Canva, Slack, Linear and Figma, among others. Anthropic gives two purposes for these connections: Claude can pull in context, and it can take action directly.

**Step 4: Build the deliverables.** Once the plan is ready, she asks for finished work without leaving the conversation. Claude can run analysis there and can create polished documents, spreadsheets and presentations. If the launch called for a website or an interactive tool, Claude could help her prototype it in the conversation as well.